**Describing web-hosted images with Claude and LlamaIndex**

When the picture lives at a URL instead of on disk, a LlamaIndex program in Python can build image documents from the addresses and pass them to an `AnthropicMultiModal` instance (`anthropic_mm_llm`, LlamaIndex's Anthropic multi-modal LLM). The March 2024 Claude Cookbook multi-modal example does so with a list called `image_urls`:

```python
from llama_index.core.multi_modal_llms.generic_utils import load_image_urls
image_url_documents = load_image_urls(image_urls)
response = anthropic_mm_llm.complete(
    prompt="Describe the images as an alternative text",
    image_documents=image_url_documents,
)
```

The function that handles the URL list is `load_image_urls`.